`POST /v1/user_profiles/{id}` updates a Claude Platform user profile and changes only the fields you send. Use it when the end customer's details or account status change, for example when a company rebrands or you suspend an account. `name` and `access_type` replace the stored value. Each field you send inside `external_user_details` also replaces its stored value, but you can't clear one, because the API rejects `null` with a `400`.